A nightly Python job at a newsletter service cleans up retired formatting Skills. The developer is upgrading to Python SDK 1.2.0 and assumes that older versions of a Skill will remain after the cleanup runs.

That assumption is wrong for this release. With the August 27, 2026 SDK versions (Python 1.2.0, TypeScript 0.122.0, Go 1.68.0, Java 2.59.0, Ruby 1.67.0, and C# 12.44.0), `client.beta.skills.delete()` began deleting a Skill together with all of its versions. The job should call it only for Skills whose every version can go.

The upgrade also needs a search of the codebase for one type name. In those releases the beta Messages type `BetaSkill`, which is the container Skill reference, was renamed `BetaContainerSkill`, so imports and annotations that use the old name have to be updated.